**Q: Am I right that Anthropic's life sciences guide prefers hands-on assessments to quizzes for certifying people's AI skills?**

You are. Anthropic's Enterprise AI Transformation Guide for Life Sciences suggests that organizations can create certification programs that validate competency through real-world assessments rather than multiple-choice tests. The guide presents certification as an option, something an organization "can also create," and raises it together with peer learning and mentorship. The suggestion comes in Step 3, "Scale impact," where the guide discusses building deep AI capability across every role, from the C-suite to bench scientists.